Half a day went into hunting for response buffering in a museum's relay, and the audio-guide scripting agent still fails on lengthy scripts. The developer assumed that replies arrive piece by piece, since nobody had disabled that. Her server runs self-hosted Claude Managed Agents with the `gateway` provider and the `vertex-raw-predict` format.

The assumption was wrong for this format. The `gateway` provider's `streaming` setting, `inference.gateway.streaming`, is off by default for two formats: `bedrock-invoke` and `vertex-raw-predict`. A server that uses either one and hasn't changed the setting gets its replies without streaming.

That changes which fix applies when only long replies fail. Turning off gateway buffering is the fix for streamed replies. For replies that don't stream, she raises the read timeouts of the model gateway and its proxies to match `limits.model_call_timeout`, which is 20 minutes by default.